A weather-analytics company reaches Claude through Claude Platform on AWS. A developer there is wiring up a token-consumption chart and goes looking for a special reporting key to create, because a friend at another company needed one.

The chart's data comes from the Usage and Cost Analytics API, which is in beta. Its credential depends on how the organization is set up. Claude Console organizations typically send a Console Admin API key or another Admin API credential, and Claude Enterprise organizations send a key with the `read:analytics` scope. On Claude Platform on AWS, requests use the platform's own credentials instead of either one. The same holds for Claude Models on Google Cloud (Anthropic managed).

So the developer skips the hunt for an Admin API key or `read:analytics` key and authenticates the analytics requests with the cloud platform's credentials.